# Who owns the fix? Routing EFS storage failures to the right person

Connecting an Amazon S3 bucket to Enterprise Frontier Safeguards (EFS, in beta) involves several people. A failure can surface in **Test setup** or later, because Anthropic repeats those checks the first time the bucket is selected for a workspace and saved. The Claude Console shows the failed checks from that save in a dialog.

**The engineer who manages the bucket** takes refusals caused by a change since the test passed: a bucket setting, the bucket's KMS key or an IAM role. After the fix, someone saves the workspace again.

**Whoever manages AWS organization policies** has two cases. A policy changed after the test can cause a refusal at save. A policy that refuses Anthropic can also produce every failure in a **Test setup** run whose first message begins "Anthropic could not assume the verify role". Look there only after the AWS setup and the dialog's command check out. If the policy is the cause, the setup files stay as they are.

**Admins of your Anthropic organization** handle Anthropic Human Review, which EFS needs off. That takes Anthropic's approval and an organization policy that doesn't require the review. A save that fails because EFS needs Human Review off, or because Anthropic doesn't offer Human Review of data in your own storage, has changed nothing.

**Your Anthropic account team** steps in when you can't tell why a check failed, or when you altered the bucket name in the dialog's command.

One cause lies outside these setup changes: another Anthropic organization may have used part of the setup or, with fixed role names, the AWS account. A lone "Another organization's External Storage" failure follows separate steps instead of fix-and-save.